Before a real estate listing generator adds anything to its backend, its tech lead fills in a dependency sheet with three columns: maturity, platform, and required headers. The new row is for having Anthropic call one of the company's URLs when something happens at the organization level, such as an encryption key that stops working.

That capability is organization webhooks, and the row reads as follows. The maturity is beta. The supported platform is the Claude API, where the feature has beta status. The beta header value is `webhooks-2026-10-07`:

```
anthropic-beta: webhooks-2026-10-07
```

Endpoints, the URLs that receive events, are managed with the Admin API under `/v1/organizations/webhooks`. The sheet should also record that the organization needs the feature turned on, because requests return a `404` without it.